Hunting through the crate's version history, the maintainer of a bedtime-story app hopes to find a Rust release old enough to suit the model that the app relies on: Claude 4.6 on Amazon Bedrock.

The search won't succeed. For Claude 4.6 and earlier models on Amazon Bedrock, the Claude API Rust SDK (in beta) has no older release to pin. The official SDK starts at `anthropic` 0.1.0, and the 0.0.x versions are a community crate with a different interface.

What works is setting the `anthropic-version` header on the call itself. Add this to the call:

```rust
.header("anthropic-version", "bedrock-2023-05-31")
```

The value changes when the client comes from the `bedrock_mantle` module, one of the SDK's two Bedrock modules:

```rust
.header("anthropic-version", "2023-06-01")
```

The maintainer therefore checks which module built the app's client and picks the matching value.